The advisor in Claude Managed Agents (beta) is a model that a session's primary thread can consult in the middle of a turn. A thread is a context-isolated event stream with its own conversation history, and the primary thread is the session's main one. What the advisor supplies is strategic guidance: help with planning an approach, a way forward when the agent is stuck, or a review of the work before the agent finishes.